**HD Video Upscaler only goes up to 1080p, right?**

No, 1080p is the lowest of the three target resolutions that the HD Video Upscaler plugin offers. Its listing in the Claude marketplace describes two ways to size the output for a video in your MegaScenes library. One is a multiplier, where the video is upscaled by 2x or by 4x. The other is a target resolution, where the choices are 1080p, 1440p or 2160p. That makes 2160p the highest named resolution, with 1440p sitting between it and 1080p. Whichever option you pick, the upscaled video is saved back to your MegaScenes library.